**Planning a handoff between agents through a memory store**

A design in which one running agent leaves a note for another must allow for lag when both run in self-hosted Claude Managed Agents sessions. The writer's worker has to upload the note, and the reader's worker has to pull it down, which typically takes well under a minute in total; between cloud sessions it is nearly immediate. The lag comes from how `EnvironmentWorker`, the Python, TypeScript or Go SDK worker, reconciles stores. It uploads agent edits and applies remote ones following tool calls, at most once per sync interval (15 s by default).